Mara uses Claude Code on the web in an environment with a short list of permitted domains. She asks Claude to download a page from Anthropic's documentation site with a shell command and wonders whether her list governs that request, since the host belongs to Anthropic.

It does, since Claude Code 2.1.239 (August 21, 2026). That release changed Claude Code on the web so that requests from Bash and other tools to non-API anthropic.com hosts, such as www and docs, go through the session's network proxy. As a result, the environment's allowed domains apply to those hosts.

If Mara wants such a request to be permitted, the host has to be covered by her environment's allowed domains. The change concerned only the non-API anthropic.com hosts.